Green and red checkmarks are all that a fitness-coaching app's speed tracker allows. That leaves its developer stuck on two kinds of row: a change whose test settled nothing, and a change that never ran against the app's Claude API workload.

For a measured latency search, in which many changes are compared on an eval, the options table has one row per lever and a Status column with exactly four values: kept, dropped, can't tell and not tried. The inconclusive change is marked "can't tell", and the one that never ran is marked "not tried". A "not tried" entry is incomplete alone and must carry its reason, for example "not tried: already in the baseline" or "not tried: small expected gain". The tags on diffs follow from these statuses, so "not tried" also makes a diff *proposed*.